# Reference cards: retired Claude Sonnet and Haiku models, sorted by destination

Each card starts from a recommended replacement and lists retired models that lead to it. A deprecated model still works but has a replacement and a retirement date assigned. A retired model is unavailable, and requests to it fail. The dates are for Anthropic-operated platforms, since partner-operated ones set their own.

## Card 1: `claude-sonnet-5-6`

Anthropic's notice of September 30, 2026 recommended this model in place of Claude Sonnet 4.5 (`claude-sonnet-4-5-20250929`). The Claude Sonnet 5.6 migration guide gives the steps.

## Card 2: `claude-sonnet-5-5`

Older Sonnet models lead here, including these:

| Model | ID | Deprecated | Retired |
| --- | --- | --- | --- |
| Claude Sonnet 3 | `claude-3-sonnet-20240229` | January 21, 2025 | July 21, 2025 |
| Claude Sonnet 3.5 | `claude-3-5-sonnet-20240620` | August 13, 2025 | October 28, 2025 |
| Claude Sonnet 3.5 | `claude-3-5-sonnet-20241022` | August 13, 2025 | October 28, 2025 |
| Claude Sonnet 3.7 | `claude-3-7-sonnet-20250219` | October 28, 2025 | February 19, 2026 |

October 28, 2025 appears in both date columns, because Claude Sonnet 3.7 was deprecated on the day that both Claude Sonnet 3.5 models were retired. Claude Sonnet 3 left on the same schedule as Claude 2 and Claude 2.1, but those two are replaced by `claude-opus-4-8`.

## Card 3: `claude-haiku-4-5-20251001`

Two Haiku models lead here, and the newer one went first. Claude Haiku 3.5 (`claude-3-5-haiku-20241022`) was deprecated on December 19, 2025 and retired on February 19, 2026. Claude Haiku 3 (`claude-3-haiku-20240307`) was deprecated on February 19, 2026 and lasted until April 20, 2026.